`allowed_domains` is an optional List of String in the `web_fetch` config of the `anthropic_beta_bedrock_agent` resource, part of the Anthropic Terraform provider. When it is set, the tool fetches only URLs whose host is one of the listed domains or a subdomain of one of them. It cannot be combined with `blocked_domains`, the list of domains that the tool never fetches.

```terraform
tools = [{
  agent_toolset_20260401 = {
    configs = [{ web_fetch = { allowed_domains = ["docs.example.com"] } }]
  }
}]
```